**A tool call that stops halfway**

An application's long Claude responses sometimes break off inside a tool call or mid-sentence. Another application finds that a single request doesn't give a turn enough time, and a third needs more output from one turn than a request can hold. All three problems point to the same beta feature of the Claude API, which spreads one assistant turn across several requests so that Claude continues where it stopped: Resumable Messages.